The Events group of the Zoom Events API has six endpoints and five base scopes in the Zoom plugin's granular OAuth scopes reference:

| Endpoint | Base scope |
|---|---|
| List events | `zoom_events:read:list_events` |
| Get an event | `zoom_events:read:event` |
| Create an event | `zoom_events:write:event` |
| Event actions | `zoom_events:write:event` |
| Update an event | `zoom_events:update:event` |
| Delete an event | `zoom_events:delete:event` |

An `:admin` variant is listed beside each scope. The plugin is part of anthropics/knowledge-work-plugins.